At a small online tutoring company, an engineer has sessions connecting, but each attempt to display a student's camera comes back with error code 2. He suspects the window handle is wrong.

The Zoom plugin's `video-sdk/windows` skill (partner-built, in anthropics/knowledge-work-plugins) points to timing instead. With the Zoom Video SDK for Windows, it says, a video subscribe call returns error 2 when the app subscribes too early. The remedy is to make the subscription inside the `onUserVideoStatusChanged` callback. A subscription attaches one user's video to one window, for example:

```cpp
user1->GetVideoCanvas()->subscribeWithView(user1Window, ...);
```

He moves that call into his `onUserVideoStatusChanged` handler. The skill lists this as the second of its most critical issues from real debugging and refers readers to `examples/video-rendering.md`.